**Receiving someone else's screen share as raw data**

When another participant shares a screen and an app on the Zoom Video SDK for Linux needs the raw data, the steps match those for raw video. The app obtains a pipe from that participant's user object, then subscribes by passing two arguments, a resolution constant and a delegate instance. The difference lies in the getter: for a share it is `user->GetSharePipe()` in place of `user->GetVideoPipe()`.

```cpp
IZoomVideoSDKRawDataPipe* sharePipe = user->GetSharePipe();

// same pattern as video
sharePipe->subscribe(ZoomVideoSDKResolution_1080P, new ShareDelegate());
```